# Four misconceptions about the `thinking` field in the Claude Messages API

**"Leaving out `thinking` means no thinking."** That described Claude Opus 4.7 and Claude Opus 4.8. Claude Opus 5 reverses the default: an absent field runs adaptive thinking, exactly as if the request body contained `"thinking": {"type": "adaptive"}`.

**"On Claude Opus 5, thinking can be disabled in any request."** It depends on the effort level in `output_config.effort`. Opus 5 takes `{"type": "disabled"}` when effort is `high` or lower. This pair fails with a 400, and so does the same pair with `max`:

```json
"thinking": {"type": "disabled"},
"output_config": {"effort": "xhigh"}
```

**"`budget_tokens` is merely deprecated, so sending it is safe."** The thinking budget parameter is deprecated on only two models, Claude Opus 4.6 and Claude Sonnet 4.6, and adaptive thinking should replace it on both. On Claude Opus 4.7 and later, Claude Sonnet 5 and later, and Claude Fable and Mythos 5/5.1/5.2 the parameter is gone, and a request that includes it gets a 400.

**"Older models accept any budget."** Models earlier than Opus 4.6 and Sonnet 4.6 do use `"type": "enabled"` with `budget_tokens`, but the number has two bounds. The minimum is 1024, and the value has to be strictly less than `max_tokens`. With `max_tokens` at 16000, a budget of 512 is too small and a budget of 16000 is too large. This one is valid:

```json
"max_tokens": 16000,
"thinking": {"type": "enabled", "budget_tokens": 1024}
```